**Why the page count now depends on your data**

Under Claude's legacy Usage and Cost API, the page size was a number of time buckets, which arrived oldest first, empty or not, each with a `results` list. After a move to the beta Usage and Cost Analytics API, the number of pages follows how many combinations have data, since idle combinations produce nothing. The response is a list of rows ranked by `order_by`, every one carrying `starting_at`, `ending_at`, a `group` of dimensions, and `usage` or `cost` metrics. The parameter counting those rows per page is `limit` (default 20, range 1 to 1,000).